**Q: Once a GitHub Enterprise configuration is deleted, I assume the compliance feed gives me nothing but an opaque ID. Is there any way to tell what it was called?**

That assumption is too pessimistic. In the Compliance API feed (`GET /v1/compliance/activities`), an admin's deletion of a GitHub Enterprise (GHE) configuration appears as `ghe_configuration_deleted`, a `GheConfigurationDeleted` object. Its `display_name` field holds the name that the configuration had at the time it was deleted. The same activity can also include `hostname` and `port`. All three are optional and nullable, so they may be missing from a given record. The `ghe_configuration_id` string and the `actor` are the non-optional fields on this type.